`aws-sdk-bedrockruntime` is the gem required by `Anthropic::BedrockClient`, the Anthropic Ruby SDK class for calling Claude with the `InvokeModel` API on Amazon Bedrock's `bedrock-runtime` endpoint. The SDK's other Bedrock class has a different pairing: `Anthropic::BedrockMantleClient` is used with the `bedrock-mantle` endpoint and requires `aws-sdk-core`. Endpoint, class and gem therefore come as a matched set on each Bedrock path.

```bash
# For Anthropic::BedrockClient
bundle add aws-sdk-bedrockruntime

# For Anthropic::BedrockMantleClient
bundle add aws-sdk-core
```